**I've been reading about the first limited release of the Claude browser extension. Am I right that it was partly meant to show Anthropic which of its defenses held up with real people using it?**

Yes. When Anthropic announced the Claude in Chrome research preview in August 2025, it described the preview as a way to partner with trusted users in authentic conditions. Watching the extension in real use, the company said, would reveal which of its current protections worked and which needed work. Claude in Chrome is an extension that lets users instruct Claude to take actions on their behalf inside the Chrome browser, and the pilot began with 1,000 Max plan users, a label that covers what are now the Max and Ultra plans.